Some problems justify waking a person immediately and others can wait for the daily summary. Anthropic's On-Call Kit calls the first tier a page and the second a morning log line, and the assignment between them is made in `ONCALL.md`. For Claude to reach a team's pager, metrics source and similar tools, the Claude org Owner attaches connections over the connector protocol MCP, with `TAG-SETUP.md` as the file covering that step.